Running code directly on Windows is one way Claude Science can execute code on your own computer, and it has specific limits. Claude can run R scripts using the copy of R that you installed yourself. Conda packages don't work yet in this mode, and neither does Claude Science's built-in R. There is also a security warning: malicious code could reach other websites.